Every consent entry that an integration receives from the Compliance API Activity Feed can be attributed to an organization, because the feed holds back the ones with no `organization_id`. Moving the `created_at` time window earlier or later does not surface the withheld entries, since the requirement applies regardless of when they were recorded. The two activity types under this requirement are `user_consent_recorded` and `user_consent_revoked`.